Taking back access that a Slack channel or workspace received from a Claude Tag Bundle starts with seeing where that Bundle is attached. The lookup shows any further attachments and gives the `btgt_` ID of the one to remove, known as a Bundle target. That ID alone isn't enough, because the Bundle's `capp_` ID must accompany it. With the beta Claude Tag API (Claude Enterprise only), Python code sends both to `bundles.targets.delete`:

```python
client = anthropic.Anthropic()

target_id = "btgt_011CZkZpBv9yQd6wKhAr8MnU1CZkZwPd5fSj8tMxUr3ZcH"

client.beta.organization.claude_tag.bundles.targets.delete(
    target_id,
    bundle_id="capp_011CZkZjLP1cWxj5EtMmdgbq",
)
```